**Troubleshooting: an SSO routing activity shows no difference**

*Symptom.* A monitor that reads `GET /v1/compliance/activities` in the Claude Compliance API raises an alert for `org_domain_sso_routing_updated`, but the domain's users sign in through the same identity provider connections as before.

*Cause.* The activity (object `OrgDomainSSORoutingUpdated`) is recorded when a verified domain's single sign-on (SSO) routing is saved or changed. A save that alters nothing still produces it, and in that case the before and after lists are the same. The presence of the activity is therefore not proof of a real change.

*Fix.* Compare the two lists before alerting. `previous_idp_connection_ids` holds the identity provider connections that the domain routed to before, and `idp_connection_ids` holds those it routes to after. Both contain IDs such as "idpc_01Ab...", ordered by when they were added to the domain, and each is empty when there was or is no routing. The `domain` string names the verified domain concerned. This plain Python function works on one parsed activity:

```python
def routing_changed(activity):
    before = activity.get("previous_idp_connection_ids", [])
    after = activity.get("idp_connection_ids", [])
    return before != after
```

The function uses `get` because both arrays are optional. It treats an absent array as empty, so a stricter monitor may prefer to flag absence separately.

*If the question was about whether SSO is required.* Routing activities describe which connections a domain uses. A change in the requirement itself is a different type, `org_domain_sso_enforcement_updated` (object `OrgDomainSSOEnforcementUpdated`). That activity tracks the requirement per surface, with claude.ai and the Console handled separately, and its `domain` string identifies the verified domain whose requirement changed.